Before giving money to a charity, a donor may want to know what it aims to do and which programs it runs. Putting the charity's name into the prompt "Tell me about the mission and programs of [organization name]" asks Claude for exactly that. Donating afterward means visiting the organization's website, since Claude's part is limited to research. On paid Claude plans, this pre-donation check runs through the Benevity connector.